Showing the local recording policy and consent state in the user interface is one feature of an Android scenario for the Zoom Video SDK. The same app relies on dynamic layouts that handle the active speaker and breakout-like flows. In the Android Video SDK guide of the Zoom plugin for Claude, published in the partner-built section of anthropics/knowledge-work-plugins, this is scenario 5, the education small-group Android client.